**Can someone sanity-check this Claude Messages API history? `tool_use_1` and the rest are shorthand for full content blocks.**

```json
[
  {"role": "assistant", "content": [tool_use_1, tool_use_2]},
  {"role": "user", "content": [tool_result_1]},
  {"role": "user", "content": [tool_result_2]}
]
```

That layout is wrong for parallel tool use. Claude made two calls in one assistant turn, and you answered with two user messages, which reduces parallel tool use. Merge them so that a single user message follows the assistant turn:

```json
[
  {"role": "assistant", "content": [tool_use_1, tool_use_2]},
  {"role": "user", "content": [tool_result_1, tool_result_2]}
]
```

Each `tool_result` points to its call through `tool_use_id`. If that user message also contains text, place the text after all of the `tool_result` blocks.